**Q: In a multiagent setup, I read the skill cap as 500 per agent. So three agents get 1,500 between them?**

The cap applies per session, not per agent. Each session in Claude Managed Agents (beta) supports up to 500 skills, counted as the deduplicated set across every agent in that session.

Your three agents therefore share one allowance of 500 distinct skills. Deduplication means that a shared skill counts once: if all three agents attach the pre-built Excel skill `xlsx`, it takes up one of the 500, not three.

Mounting more skills also increases the time that the session's sandbox takes to start, so give each agent only the skills its task needs.